Showing an example of the voice that is wanted works better than listing "Don't do this" rules, Anthropic found, and any required length or style belongs explicitly in the prompt. The advice matters because of a change in defaults that Anthropic described in April 2026: answers now run shorter for simple lookups and longer for open-ended analysis, tracking how complex the task is, without the default verbosity of Opus 4.6. This behavior belongs to Claude Opus 4.7.